Claude for Nonprofits, Anthropic's offering for nonprofit organizations, connects Claude to tools that a nonprofit already uses. These include Salesforce, the organization's productivity suite, and nonprofit-specific plugins like Blackbaud, Benevity and Candid. With these connections, a team can work across the tools in one place.